**Authentication for Update Service Account Workspace Member**

The Claude API's Update Service Account Workspace Member endpoint, which changes a service account's role in a workspace, requires an OAuth access token with the `org:admin` scope. There are two ways to get such a token. One is a workload identity federation (WIF) rule, and the other is this command:

```bash
ant auth login --scope org:admin
```

An Admin API key is not an accepted credential for this endpoint.